**Worked example: scoring a sales call in discover-brand**

Tribe AI's Brand Voice plugin for Claude Cowork includes a discover-brand skill whose ranking reference scores a sample Gong recording, "Top Performer Call — Enterprise Close", from 2 months ago. Five factors are applied in priority order, led by recency (30%), explicitness (25%) and authority (20%):

```
final_score = (recency × 0.30) + (explicitness × 0.25) + (authority × 0.20)
            + (specificity × 0.15) + (consistency × 0.10)
ranked_score = final_score × category_trust_weight
```

**Category.** The call is CONVERSATIONAL, meaning implicit brand voice from actual communications. That category covers sales call transcripts, especially successful ones, along with meeting notes containing customer-facing language, internal discussions about positioning and Slack threads on brand decisions. Such material is valuable for patterns but not prescriptive, so its trust weight is 0.6.

**Recency.** At 2 months old, the call scores 1.0.

**Explicitness.** It scores 0.2, the level for voice inferred from conversational patterns. Sources that define voice explicitly rank above those that only demonstrate it: implicit patterns in templates or examples get 0.4, documented tone guidelines ("Emails should be...") 0.7, and explicit brand instructions ("Our voice is...") 1.0.

**Authority.** A senior AE earns 0.4, the score for team leads or senior ICs. Higher organizational authority counts as more trustworthy, so marketing leadership would get 0.7 and the official brand team or C-suite 1.0, while an individual contributor or unknown author would get 0.2.

**Result.** With specificity at 0.7 and consistency at 0.4, the calculation is (1.0×0.30 + 0.2×0.25 + 0.4×0.20 + 0.7×0.15 + 0.4×0.10) × 0.6 = 0.345.